**A run that reads as running but shows no activity**

After interrupting a Claude Managed Agents (beta) session, a client lists events and sees that an open dynamic workflow run last reported running. That reading can be misleading, since a run paused following an interrupt may go on showing as running, and the running status never implies that a thread is busy. Within those limits, the latest status event of an open run, once one exists, distinguishes running from idle. The events to request are `workflow_run.status_running` and `workflow_run.status_idle`, added to the `types[]` filter of the session's event listing.